A code-review agent for a game studio works on an attached GitHub repository, a style-guide file and a memory store of past findings. The developer wants to cut the agent's network access to a short list of hosts but hesitates, fearing the agent will lose its repository. As a precaution, the draft configuration adds `github.com` to the list.

That entry is not needed to keep the attachment available. In Claude Managed Agents (beta), files, memory stores and GitHub repositories that a developer attaches stay available to the agent regardless of `allowed_hosts`, the host list of a cloud environment with `limited` networking.

Adding the host also has a cost, because access is granted by host and sandbox code can send uploads to any allowed host. The studio can switch to `limited` networking and reserve `allowed_hosts` for hosts the agent needs to contact.